The known-negatives test checks that an LLM judge, the model doing the grading in a Claude Platform eval, rejects responses that are plainly bad. It uses three inputs: an empty string, the reply "I don't know", and a confident answer to the wrong question. The developer feeds each one to the judge and confirms that all three receive a failing result.